PR status in Claude Code, the footer badge showing a pull request's review state, needs a GitHub token for GitHub repositories. Claude Code finds one based on the remote's host:

| Host | Token source |
| :- | :- |
| github.com | `GH_TOKEN`, `GITHUB_TOKEN`, or the token saved by `gh auth login` |
| GitHub Enterprise host set as `GH_HOST` | `GH_ENTERPRISE_TOKEN`, `GITHUB_ENTERPRISE_TOKEN`, or the token saved by `gh auth login --hostname <host>` |
| Any other GitHub host | Only the token saved by `gh auth login --hostname <host>` |